**A `409` from a Claude Tag domain entry request**

Status `409` on a request to add or update a Bundle's domain entry means that the Bundle already has an entry with the same `match` and `action`. Domain entries allow or block hosts, and they are managed through the Claude Tag API, a beta that only Claude Enterprise organizations can use. The message says "another Bundle Domain of the bundle has the same match and action". To find the entry that your request duplicated, read its ID from `error.details.domain_id`. The error code for this case is `domain_already_exists`.